**Q: What happens if my prompt is too big for Sonnet 5.5?**

The Messages API request fails with a 400 error of type `invalid_request_error`. The limit at work is the context window, into which the input tokens plus `max_tokens` must fit. The Claude Cookbook's extended thinking example provokes the error on Claude Sonnet 5.5 with the Anthropic Python SDK:

```python
import anthropic

client = anthropic.Anthropic()

long_content = "Please analyze this text. " + "This is sample text. " * 300000
client.messages.create(
    model="claude-sonnet-5-5",
    max_tokens=20000,
    thinking={"type": "adaptive"},
    messages=[{"role": "user", "content": long_content}],
)
```

In that run the message was `prompt is too long: 1800065 tokens > 1000000 maximum`. The first number is the size of the prompt that was sent, and the second is the maximum allowed. To measure a prompt beforehand, call `client.messages.count_tokens(model="claude-sonnet-5-5", messages=messages)` and read `input_tokens` from the result.